A freelance web developer promised a museum a bare video window for its virtual tours, with no toolbar at all. He reasoned that if he could put his own button on the Zoom toolbar, he could take Zoom's buttons off just as easily.

The Zoom plugin, a partner-built Claude plugin in anthropics/knowledge-work-plugins, describes this as a forum expectation mismatch in its reference on Component View UI customization. Component View is the npm form of the Zoom Meeting SDK for Web. The reference says the SDK supports adding custom toolbar buttons, but removing all built-in controls, such as Participants, Audio, Video and Share, is not always supported.

Stylesheet tricks are a weak fallback: the reference warns that CSS-hacking the Zoom UI is brittle and can break across SDK updates. The developer should tell the museum that a fully empty toolbar may not be supported.